One date takes three forms in the sample brand rules for Acme Corporation, a made-up company: 2025-01-15 in ISO style (YYYY-MM-DD), 15 January 2025 for the UK (DD Month YYYY), and January 15, 2025 for the US (Month DD, YYYY). Euro amounts swap the separators, giving €1.234,56, whereas pounds and dollars appear as £1,234.56 and $1,234.56. These formats are listed under International Considerations in REFERENCE.md of the applying-brand-guidelines skill, in Anthropic's claude-cookbooks GitHub repository.